A chess-coaching site's developer has begun hand-writing network rules so that the pod connecting Claude to the game-analysis server can talk to nothing else. The Anthropic Helm chart for MCP tunnels on Claude Platform (research preview) already offers this through Kubernetes NetworkPolicy values.

Inbound traffic needs no work: `networkPolicy.ingress.enabled: true` is the default and denies ingress to the proxy pod. Outbound restriction is optional and is switched on with `networkPolicy.egress.enabled: true`. After that, `networkPolicy.egress.mcpServers` has to list pod label selectors or CIDR ranges covering the upstream MCP servers, here the analysis server. A separate value, `networkPolicy.egress.cloudflaredEgressCIDRs`, allows the cloudflared container to reach the tunnel edge. The developer sets these in a complete `values.yaml` and applies them with `helm upgrade`, passing `--version` and `-f values.yaml`.